Reviewers at a banking app's engineering team keep refusing their agent's attempts to open tracker issues in the wrong project, then typing a separate chat message to explain why. Claude Managed Agents (beta) lets the reason travel with the refusal. The `user.tool_confirmation` event, which answers a call that is waiting for approval, has a `deny_message` field, called `denyMessage` in Java and PHP and `DenyMessage` in C# and Go.

```json
{
  "type": "user.tool_confirmation",
  "tool_use_id": "sevt_011CZkZcNqT9bT4Xuw6Zr3Mo",
  "result": "deny",
  "deny_message": "Do not create issues in the production project. Use the staging project."
}
```

The denied tool does not run. What the agent receives is a tool result stating that the call was rejected, and the reviewer's message is included in it. This event works only for calls whose `evaluated_permission` is `ask`; others return a 400 error.